An investor relations director has a pitch deck and a quarterly letter ready to send, and the compliance reviewer who has to look at them is also trying to keep up with a batch of newly published rules.

Anthropic's guide "The AI investment firm" describes Claude helping with both jobs. For the outbound material, Claude gives decks and letters a first-pass check against the SEC Marketing Rule; the guide presents this as an initial check. For regulatory change, Claude maps new regulatory releases to two things: the firm's compliance calendar and the policies that each release affects. The guide groups these tasks with keeping records of AI use, where the firm captures prompts and responses in its compliance archive.